**How long does a finished agent stay ready in Claude Code's agents view? A colleague told me one hour.**

One hour was the earlier figure. Claude Code 2.1.341, released on December 9, 2026, improved the agents view so that agents that have finished usually stay ready for up to 4 hours instead of one. Two qualifiers matter. The longer window applies while the agents view is open, and it's "usually" and "up to" 4 hours rather than a guarantee. If you plan to return to a finished agent later, leave the view open.